**`color` field of Claude Code's `spellcheck` setting**

`color` sets the color of the underline Claude Code draws under misspelled words in the prompt input. It accepts a color name like `yellow`, or a value in the form `#rrggbb`, `#rgb`, `rgb(r,g,b)`, `ansi256(n)`, or `ansi:<name>`.

```json
{
  "spellcheck": { "enabled": true, "color": "yellow" }
}
```

Without the field, Claude Code uses your theme's error color, and it does the same for any value it doesn't recognize.